**Q: I keep seeing "Claude Models on Google Cloud (Anthropic managed)" and I assumed Google runs the models and Anthropic just lends its name. Have I got that right?**

No, the operator is Anthropic. Claude Models on Google Cloud (Anthropic managed) is the Claude API, and Anthropic runs it. Google Cloud's role is the route in: you reach the API through your own Google Cloud project. Anthropic's changelog says it directly: "It's the Claude API, run by Anthropic and reached through your Google Cloud project." Google Cloud also provides the controls around it, with Google Cloud IAM governing access and Google Cloud Marketplace handling billing.